`active-share-change` is the Zoom Video SDK for Web event that tells an app someone has started or stopped sharing a screen. Apps subscribe to it on the client with `client.on`. The payload carries two fields: `state`, which is `'Active'` or `'Inactive'`, and `userId`, which identifies the person sharing.

```javascript
client.on('active-share-change', async (payload) => {
  const { state, userId } = payload;
  console.log('Share change:', state, 'from user:', userId);
});
```